Someone who belonged to an RBAC group for only part of a UTC day still matches that group for the day in a group-scoped activity report, because holding the group at any moment of the day is enough. The entire daily series is rebuilt for the group from the activity of individual members. Claude Enterprise organizations get this behavior by passing an `rbac_group_id` filter to Get Activity Summaries (`GET /v1/organizations/analytics/summaries`) in the Claude API with a `read:analytics` key, and the matching method is called time-of-usage attribution.